**Two admin decisions about Claude Code channels**

An admin makes two separate decisions about channels, the research preview feature that lets an MCP server push events into a running Claude Code session. The first is whether any channel may deliver messages at all, development-flag channels included. The second, which matters only after channels are on, is which plugins are allowed to register. Both decisions live in managed settings, so users have no way to override them. The on/off decision is `channelsEnabled`, which has to be `true` for delivery, and the plugin selection is `allowedChannelPlugins`.